**What happens if an MCP tool dumps a gigantic response into my Claude Managed Agents session? One of ours can return a whole export, and I'm worried it will swamp the agent.**

Claude Managed Agents moves oversized results out of the way for you. When a tool returns more than 100,000 characters (roughly 25,000 tokens), the output is automatically written to a file in the sandbox, the container where the session's file and shell tools run. The agent receives two things in place of the full response: a truncated preview and the path of that file. If it needs the rest of your export, it can open the path with `read`, the built-in file-reading tool in `agent_toolset_20260401`, and get the complete content.